Creating an agent in Claude Managed Agents (beta) returns more than the configuration you submitted. The API attaches an `id`, a `type`, a `version` and timestamps, as in this excerpt of a create response:

```json
{
  "id": "agent_01HqR2k7vXbZ9mNpL3wYcT8f",
  "type": "agent",
  "version": 1,
  "created_at": "2026-04-03T18:24:10.412Z",
  "updated_at": "2026-04-03T18:24:10.412Z"
}
```

The `id` is the value that sessions use to reference the agent. The `version` starts at 1 and increments each time an update changes the agent.